A parallel session and a subagent are different things in Anthropic's AI-native SDLC playbook. A parallel session is another full Claude Code instance working a separate task in its own git worktree (a separate checkout on its own branch), and it knows nothing about the other sessions. A subagent runs inside a single session as a scoped helper with its own context window and tool limits, suited to jobs that recur across tasks, such as verifying the app runs as expected. Parallel sessions raise the number of tasks in flight, while subagents keep each session focused on its own task.